**`client.beta.messages.create` with an effort-only message (Python)**

In the Anthropic Python SDK, `client.beta.messages.create` sends a per-message effort change (beta) when `betas` holds the header value and `messages` holds an empty `system` entry. Below, Claude Opus 5.6 keeps a top-level effort of `high`, and the final user turn, a routine follow-up, runs at `low`.

```python
response = client.beta.messages.create(
    model="claude-opus-5-6",
    max_tokens=4096,
    output_config={"effort": "high"},
    messages=[
        {"role": "user", "content": "Plan a migration from SQLite to PostgreSQL in three short steps."},
        {"role": "assistant", "content": "1. Export the SQLite data. 2. Create the PostgreSQL schema. 3. Import the data and verify row counts."},
        {"role": "system", "content": [], "output_config": {"effort": "low"}},
        {"role": "user", "content": "Summarize the plan in one sentence."},
    ],
    betas=["mid-conversation-output-config-2026-07-01"],
)
```